A math-homework helper checks a single yes/no value to learn whether its Claude model can think before answering. The value is true for Claude Opus 4.8, so the developer concludes that any style of thinking will do.

That conclusion skips a level. In the Claude Models API, `capabilities.thinking` has an overall `supported` flag plus separate flags for each thinking type under `types`. The response for `claude-opus-4-8` shows:

```json
"thinking": {
  "supported": true,
  "types": {
    "enabled": {"supported": false},
    "adaptive": {"supported": true}
  }
}
```

Claude Opus 4.8 supports thinking overall, with the `adaptive` type supported and the `enabled` type not supported. The helper should test the type it intends to use. In the Python SDK:

```python
m = client.models.retrieve("claude-opus-4-8")
if caps := m.capabilities:
    caps.thinking.types.adaptive.supported
```

The guard covers the case where `capabilities` is `None`.